**How Gumroad adopted Claude, stage by stage**

Anthropic's customer case study on Gumroad, an e-commerce platform for digital creators, describes the company's adoption of Claude without giving calendar dates. The stages run as follows.

**Stage 1: Caution.** Founder and CEO Sahil Lavingia began skeptical of AI. "I was concerned about its potential impact on creative industries," he said.

**Stage 2: A changed view.** Lavingia said that seeing how Claude enhances productivity without replacing human creativity changed his perspective.

**Stage 3: Model choice.** Gumroad picked Claude 3.5 Sonnet for its speed, accuracy, and versatility in coding tasks. Lavingia said the model had "virtually no hallucinations, which is important when writing code."

**Stage 4: Bringing the engineers along.** Using Claude meant moving to an Integrated Development Environment, the application in which programmers write code, that supported it. Some engineers were reluctant at first. Lavingia said he had to do a little "Founder Mode," and that it took no more than a couple of months for the whole team of 30+ people to be on board. Every engineer eventually switched.

**Stage 5: Support staff fixing issues.** By Lavingia's account, the customer support team used Claude to triage issues and often fix them. That lightened the engineering team's load, and support staff handled work that once needed an engineer.

**Stage 6: Exploration.** Lavingia said Gumroad was exploring AI to help creators improve product descriptions and come up with new product ideas, along with legal document generation, natural language account management, and automated content moderation.